With a stopwatch and a notebook, the maker of a woodworking cut-list app has been timing replies from Claude Opus 5.6. His theory is that slow replies are the ones where the model reasoned at length about board layout.

The Messages API reports this directly. Under adaptive thinking, where Claude determines for each request whether to think and for how long, the response's usage includes a count of thinking tokens. The path is `usage.output_tokens_details.thinking_tokens`:

```json
{
  "usage": {
    "output_tokens": 505,
    "output_tokens_details": {
      "thinking_tokens": 163
    }
  }
}
```

In this response `thinking_tokens` is 163, nested one level below `usage`, inside `output_tokens_details`, while `output_tokens` is 505. Logging that field for each cut-list request replaces the stopwatch guesswork. Tracked over a sample of real traffic, it also shows what a later change to effort or to the prompt did.